Which secret should the new reporting job load? A developer at a used-car ad writing service asks this while wiring up a dealer-by-dealer Claude usage summary. The obvious candidate is the token that the back end already uses to bill dealers.

That token belongs to the operator service account of the company's Linked billing app (Claude Platform OAuth, a Beta Service), and it's the wrong choice. Its federation rule grants `workspace:developer` by default, not `org:admin`. The Usage and Cost Analytics API, which reports usage for each customer's user profile, needs an Admin API credential. Two examples qualify:

* An Admin API key
* An OAuth access token with the `org:admin` scope

The reporting job should load one of those. Adding `org:admin` to the operator service account is not the fix, because that scope covers the whole Admin API.